`managedMcpServers[].oauth.authFlow` is a setting on an individual managed connector entry, added for third-party (3P) deployments in Claude Desktop v1.25927.0 (2026-08-04). It lets that connector sign in through the operating system's Microsoft Entra account broker on Windows and macOS. With the broker in use, Conditional Access policies that require a managed device no longer block the connector. Devices without a broker keep using browser sign-in.